**Q: We have our own genome and annotation files. My understanding is that nf-core/rnaseq can take them even though we haven't built a STAR index. True?**

True. For a custom reference in nf-core/rnaseq 3.22.2, the nextflow-development skill in Anthropic's Bio-Research plugin shows these parameters:

```bash
--fasta /path/to/genome.fa \
--gtf /path/to/annotation.gtf \
--star_index /path/to/star/  # Optional, builds if absent
```

Pass the genome FASTA file with `--fasta` and the GTF annotation file with `--gtf`. The third parameter, `--star_index`, points to a pre-built index for the STAR aligner and is optional. When it is absent, the pipeline builds the index itself.